**What does Claude run for `clean_gone` in the commit-commands plugin, and in what order?**

The `clean_gone` command, part of the commit-commands plugin in anthropics/claude-plugins-official, gives Claude three steps in a fixed sequence. The first lists branches to find any with [gone] status, meaning deleted on the remote but still present locally:

```bash
git branch -v
```

The second lists worktrees to identify those that have to be removed for [gone] branches:

```bash
git worktree list
```

The third step is a bash loop that goes through the [gone] branches, removes their worktrees and deletes the branches. The two listing commands therefore come before anything is removed.